SonarQube Agent Plugins is a plugin listed in the Claude marketplace on claude.com. It integrates SonarQube code quality and security analysis into Claude Code, so the two kinds of analysis it covers are code quality and security, and the Claude product it targets is Claude Code. Its marketplace listing includes a link for viewing the plugin's source.